# Comparing the Clinical Data Skills in Claude for Healthcare

Several skills (procedures that Claude reads) in the Claude for Healthcare plugin, from the repository anthropics/healthcare, deal with clinical text or records. They differ in where they start and what they produce.

| Skill | Starts from | Produces |
|---|---|---|
| doc-extract | A document file | Plain text |
| clinical-note-extract | Clinical notes | Structured data |
| fhir | A hospital's FHIR R4 server | A patient's clinical data and notes, plus structured findings |
| icd10-cm | A clinical note | Billable ICD-10-CM diagnosis codes |
| procedure-coding | Clinical documentation | CPT and HCPCS Level II procedure codes |

**Text versus structure.** The doc-extract skill returns plain text from PDF, DOCX, XLSX, PPTX, RTF, or plain text/markdown/HTML files. The clinical-note-extract skill aims at structured data instead, and it extracts with span-level provenance and null-safety.

**Using FHIR versus building with it.** FHIR is a standard for exchanging health data. The fhir skill connects to a server from Epic, Oracle Health/Cerner, MEDITECH or athenahealth, or to any SMART-on-FHIR endpoint, and pulls patient data from it. A similarly named skill, fhir-developer, has another job: it is a FHIR API development guide for building healthcare endpoints.

**Diagnoses versus procedures.** Both coding skills are described in the README as working "the way a professional coder builds the claim." They split by code set. Diagnosis codes come from icd10-cm, and procedure codes come from procedure-coding.